Claude Code for GitLab CI/CD is an integration that brings Claude Code into a GitLab development workflow. It runs each AI task inside an isolated GitLab CI/CD job, and the results are committed back to the project through merge requests (MRs). The integration is currently in beta, which means that its features and functionality may change as the experience is refined.